**Q: We suspect an owner's account is compromised, and the only Admin API key we have was made by someone who left. Are we stuck?**

Not if that key has the `write:members` scope. It continues to work after its creator leaves the Claude Enterprise organization or changes role. With it, the beta endpoint `POST /v1/organizations/users/{user_id}/sign_out` can sign out owners, members with the `membership_admin` role, and members whose custom roles include the permission to manage owners. Your organization's primary owner is the one exception.

There's also a route without a key. Another owner, or the primary owner, can sign out the same people with **Sign out everywhere** on the Members page of claude.ai organization settings.